**Q: Constructor args for the example caption listener in the Zoom plugin's Windows guide: required or not, and what types?**

Both are optional. In the Windows captions guide of the Zoom plugin (a partner-built Claude plugin in Anthropic's knowledge-work-plugins repository), the example class `ClosedCaptionControllerEventListener` takes two callbacks, `onTranscription` and `onCaption`, and each defaults to `nullptr`. They have separate aliases but the same underlying type, `std::function<void(const std::wstring&, unsigned int)>`:

```cpp
using TranscriptionCallback = std::function<void(const std::wstring&, unsigned int)>;
using CaptionCallback = std::function<void(const std::wstring&, unsigned int)>;

ClosedCaptionControllerEventListener(
    TranscriptionCallback onTranscription = nullptr,
    CaptionCallback onCaption = nullptr
);
```

The class keeps them in the private members `m_onTranscription` and `m_onCaption`. It also declares a private helper, `std::string wstringToUtf8(const std::wstring& wstr);`, which converts a wide string to a `std::string`.